**Q: To take a person out of one workspace in the Claude API, I call `DELETE /v1/organizations/users/{user_id}`, don't I?**

No. That call is Remove User, and it removes the member from the organization. An individual workspace member has a separate path containing both the workspace ID and the user ID, and it supports three methods:

```
GET    /v1/organizations/workspaces/{workspace_id}/members/{user_id}
POST   /v1/organizations/workspaces/{workspace_id}/members/{user_id}
DELETE /v1/organizations/workspaces/{workspace_id}/members/{user_id}
```

`GET` (Get Workspace Member) retrieves the member, and `POST` (Update Workspace Member) updates the member. The one you want is `DELETE` (Delete Workspace Member), which deletes the workspace member.